**A Word file I know is labeled came through Inference hooks with `time_limit` and no labels. Did Purview strip them?**

The frame says nothing about what the file holds. Anthropic waits 1 second for an uploaded file's Microsoft Purview sensitivity labels, and a read that runs out of time is reported like this:

```json
"sensitivity_labels": {
  "type": "not_checked",
  "reason": "time_limit"
}
```

Two other named reasons go with `not_checked`. `failed` covers a read that failed, one Anthropic skipped, or an answer Anthropic couldn't rely on. `not_supported` means the upload route doesn't read labels. The reason is `null` when none fits. Your AI security server receives these file frames through file checks, a beta feature of Inference hooks for Claude Enterprise organizations.